**If I delete a vault credential, is the running agent cut off?**

*Experienced with secret rotation, new to Claude Managed Agents vaults. Do live sessions need a restart to lose a deleted credential, and does deletion end them?*

No restart is needed. In Claude Managed Agents (beta), archiving or deleting a vault or a single credential removes the secret from running sessions. Allow for a delay before that takes effect.

The sessions themselves keep running, so send each one a `user.interrupt` event as well. There is also a leftover to consider: if the agent already used the secret to fetch a token, that token remains in the sandbox. When a key might be exposed, rotate it at the service that issued it.